Subagents, vaults and memory were the examples of production features on Anthropic's Managed Agents platform that one Code w/ Claude 2026 session description cited, telling attendees they would get a roadmap to such features. The same description said participants would also take away a running agent and "the mental model for the server-side loop". The workshop that it described was "Ship your first Managed Agent".